**Reviewing Terraform changes for our Claude Tag setup. Which edits should I flag as dangerous to a channel's data?**

Flag anything that destroys the `anthropic_beta_claude_tag_slack_channel` resource, which happens in three ways: someone runs `terraform destroy`, deletes the resource block, or changes the `slack` argument that holds Slack's workspace and channel IDs. Each one removes the channel from Claude Tag, taking its sessions and memory with it, and the removal can't be undone.

The plan for all three fails while `deletion_protection` is `true`, its default, so a change that sets it to `false` deserves the same scrutiny. This applies to the beta Claude Tag API, which only Claude Enterprise organizations can use.